**Context editing clears tool results without warning Claude Opus 5.6**

Context editing (beta) can clear tool results from a conversation. Claude 5.5 and earlier models are warned before that happens; Claude Opus 5.6 is not. After migrating, verify that your agent stores the results it will need before they are cleared, using the memory tool, for instance. Where it fails to do so, put the tools that return those results in the `exclude_tools` option.